Bearer token authentication is a way to call Claude on Amazon Bedrock's `bedrock-runtime` endpoint with a token in place of AWS credentials. It suits corporate environments in which teams need Bedrock access without managing AWS credentials, IAM roles or account-level permissions. The token can be set in the `AWS_BEARER_TOKEN_BEDROCK` environment variable or handed to an Anthropic SDK client.